**Managing Expo workflows with an agent**

Four actions are available to an agent working on Expo workflows and job logs: creating, validating, running and monitoring. A developer could, for example, have the agent create a workflow, validate it, run it and then watch the job logs. The Expo connector on the Claude marketplace offers this under its CI/CD (continuous integration and delivery) workflows feature.